# JWT Token and OBF Token Compared

A transcription bot built on the Zoom Meeting SDK for Linux carries two tokens, according to the "Transcription Bot (Linux)" guide in the partner-built Zoom plugin for Claude. They serve separate purposes and come from separate places.

| | JWT token | OBF token |
|---|---|---|
| Purpose | SDK authentication | Joining external meetings |
| Origin | Generated from the app's client ID and client secret | Requested from the Zoom REST API |
| Skill listed for it | zoom-oauth | zoom-rest-api, which also fetches meeting details |

A third skill, meeting-sdk/linux, is the primary one and covers the headless meeting bot itself.

For the JWT token, the guide posts the client credentials to the developer's own authentication service, shown at a placeholder address:

```bash
curl -X POST https://your-auth-service.com/generate-jwt \
  -d '{"client_id": "YOUR_CLIENT_ID", "client_secret": "YOUR_CLIENT_SECRET"}'
```

The OBF request goes to Zoom and carries an access token in an `Authorization: Bearer` header:

```bash
curl -X POST "https://api.zoom.us/v2/users/{userId}/token?type=obf&ttl=7200" \
  -H "Authorization: Bearer YOUR_ACCESS_TOKEN"
```

In the C++ code, the JWT token is the first to be used. It is placed in the `jwt_token` field of an `AuthContext`. The bot then creates an `IAuthService`, attaches a delegate derived from `IAuthServiceEvent` (the object that receives the authentication result), and submits the context:

```cpp
AuthContext auth_ctx;
auth_ctx.jwt_token = jwt_token_from_step1;

IAuthService* auth_service;
CreateAuthService(&auth_service);
auth_service->SetEvent(new MyAuthDelegate());
auth_service->SDKAuth(auth_ctx);
```

The OBF token is used later, when the authenticated bot joins the meeting.